Twenty chat messages and saved notes at a veterinary-clinic software company refer to one network rule by its ID. The rule lets Claude reach a lab-results status host from Slack, and the developer who maintains it has been deleting and recreating it for every tweak.

An update is the better fit. In the Claude Tag API (beta, Claude Enterprise organizations only, beta header `experimental-claude-tag-2026-10-21`), that rule is a domain entry in a Claude Tag Bundle: it allows or blocks Claude's requests to the hosts it names. Updating the entry changes which requests it matches, and the entry keeps its `apr_` ID, so the notes stay correct.

Two rules govern the update. A field that the request leaves out keeps its stored value. A list that the request sends replaces the stored list completely. The Enterprise Admin API key needs the `write:claude_tag` scope.